An internal human review system is the Comprehensive Safeguard, the fourth tier of strategies that Anthropic suggests for a Claude API deployment. The system flags prompts that have been marked as harmful, either by Claude when it is being used for content moderation or by a moderation API. With those flags in hand, the developer can intervene to restrict or remove users who have high violation rates.